Reliable knowledge cutoffs split the current Claude lineup and the legacy Claude Opus 5.5 into two groups. The term refers to the date through which a model's knowledge is most extensive and reliable. Claude Opus 5.6 and Claude Sonnet 5.6 have a cutoff of October 2026. Claude Fable 5.2 and Claude Haiku 5.5, although both are current models, share the June 2026 cutoff of Claude Opus 5.5.